Short-lived machines annoy SSH users with fingerprint prompts, so Ingrid, a systems administrator at a robotics company, is tempted to silence them in everyone's SSH configuration. Her tool recycles names such as `devbox-7`, and engineers create those machines from Claude Desktop to run Claude Code on them.

For hosts that an `sshHostCommands` command makes (the setting that lets Desktop run a tool to create a machine and connect to it), host key checking should stay on, with a `known_hosts` file kept for those hosts. A host key identifies a particular machine, and `known_hosts` is where SSH records it.

If `StrictHostKeyChecking` is `no` or `accept-new` and nothing records the key, users can connect to a different machine without a warning when the tool reuses a host name. Ingrid leaves checking on and makes sure the keys are recorded.